**Q: Since uploading to the Claude Files API costs nothing, I figured I could ask questions about a huge PDF without paying for its contents. Right?**

Only the first half is right. File operations in the Files API, meaning upload, list and delete, are free. The file's content is a different matter: when you reference it by `file_id` in a Messages API request, that content is billed as input tokens.

So uploading a contract, listing your stored files and deleting the contract afterward carry no charge, while using the contract in a message does. What the Files API saves you is sending the same file again across multiple API calls. It does not exempt the content from input token billing.